Haiku users who want answers from live web content can pick Claude Haiku 5.5 or `claude-haiku-4-5-20251001`. Sonnet offers versions 4.6, 5, 5.5 and 5.6. The Opus choices are `claude-opus-4-5-20251101` and versions 4.6, 4.7, 4.8, 5, 5.5 and 5.6. Claude Fable and Claude Mythos each qualify in versions 5, 5.1 and 5.2, and Claude Mythos Preview qualifies as well. Together these are the models that the web search tool on Claude Platform supports.